To catch oversized schemas before release, a developer of a farm-equipment rental agent wrote a build check with three counters. When all three stay in range, the build is marked safe for Claude Haiku 4.5.

The counters match the published complexity limits of structured outputs on Claude 5.5 and earlier models: 20 tools with `strict: true`, 24 optional parameters (those not in `required`), and 16 parameters that use `anyOf` or type arrays, each measured over the whole request. The check is still incomplete, because additional internal limits apply alongside those three. Staying under 20, 24 and 16 doesn't rule out reaching one of them.

The agent therefore also needs to handle a request that returns `Schema is too complex for compilation.` When that message appears, making parameters `required` where possible simplifies the schema.